`org_library_submission_withdrawn` is an activity type in the Claude Compliance API activity feed, which is read with `GET /v1/compliance/activities`. It records that a pending submission to the organization library was withdrawn before any reviewer decided on it. A submission is a member's own skill or plugin put forward for publication into that library. The string field `source_plugin_version_id` gives the version that had been submitted, and `source_plugin_id` identifies the member's skill or plugin itself.